Three small modules make up the client library behind a car-wash chain's promotion writer: one for agents, one for sessions and one for environments. The developer added a comment about data handling to the sessions module only, reasoning that conversations live there and the other two must follow different terms.

The comment belongs in all three. For Claude Managed Agents, which is in beta and includes outcomes (rubric-graded iteration toward a defined result), the data handling terms apply to these endpoints:

- `/v1/agents`
- `/v1/sessions`
- `/v1/environments`

The terms are the same for each. They are not eligible for HIPAA. They are also not eligible for zero data retention (ZDR), except for self-hosted Managed Agents under Legacy ZDR. The sessions module can keep one extra remark, namely that sessions are stateful resources whose transcripts persist until the developer deletes them.